# On-call runbook: every project tags call is failing at once

Use this runbook when all requests to the Claude Admin API for project tags fail together, rather than a single project or value. Project tags are in beta. Start from the HTTP status.

**Status `404` on everything.** Run one probe: list the organization's tag keys, reusing the failing client's Admin API key and headers. If the probe also returns `404`, the endpoints aren't available to that request. Work through three causes:

1. The beta header `ce-project-tags-2026-10-09` is absent. Every request must carry it.
2. The key belongs to a parent organization. Replace it with one from the organization that holds the projects.
3. The organization doesn't have access to project tags.

**Status `403`.** Look in the response body for `error.details.error_code`.

- If it reads `ip_not_in_allowed_range`, the request originated outside the organization's IP allowlist. Move the call to an allowed address.
- If no error code is present, check the Admin API key's scopes, because it lacks the one that the request needs.

**Status `429`.** Read the `retry-after` header, pause for that many seconds, and resend.

**Status `503`.** Resend the request. When the failed call was a `POST`, the change may have gone through despite the error. Repeating it produces the same result, so no cleanup step is needed before the second attempt.

**What to put in the handoff note.** Record the status, the error code if one was returned, the result of the tag-key probe, which organization issued the key, and the address that the request was sent from.